Sometimes the next step after a failed Compliance API delete is a message to your Anthropic representative rather than another request. That holds when `DELETE /v1/compliance/apps/projects/{project_id}` or `DELETE /v1/compliance/apps/chats/files/{claude_file_id}`, used in the new projects experience, answers 503 with "Anthropic cannot establish where an organization's data is stored, so nothing was deleted." Every such response has `x-should-retry: false`, and a repeat call gets the same result. Send the `request-id` header value if the content must still be removed. The error code for this condition is `organization_data_location_unknown`.